During a pilot at an architecture practice, Yusuf wants to know how often staff turn down edits that Claude proposes in their documents.

The Claude for M365 add-in reports this through a custom OpenTelemetry collector, which Claude Enterprise organizations and direct-provider deployments on Amazon Bedrock, Google Cloud Vertex AI, Microsoft Foundry, or an LLM gateway can set up. On an `agent.tool_execution` span, `tool.accept_decision` `manual` means approval was required before the tool ran. If the user declined, or pressed Stop before answering, the span carries `tool.success` `false` and `tool.error_type` `user_rejected`, so Yusuf's count includes both cases.

`auto_accept` means no approval was required when the tool started. It applies to most read-only tools, to most built-in edit tools in "Accept all edits" or "Skip all permissions" mode, and to a connector tool after the user chose to always allow that connector's tools.